Three situations come up when choosing where to build an agent with Claude. A team that wants a custom agent loop builds on the Messages API. A team that wants stateful agents managed on the server, with persistent agent configs, per-session sandboxes, and tool execution hosted by Anthropic, uses Claude Managed Agents (beta). A team whose platform does not support Managed Agents turns to tool use on the Messages API instead.